Asana AI Teammates are prebuilt agents that use context from the Asana Work Graph. Each one has its own identity, scoped permissions and audit trail. Anthropic named them among the productivity apps added to Claude Marketplace on November 4, 2026, and says that they help teams handle multi-step work while routing decisions that need judgment to the owner.